A crossword app feeds a forecasting notebook that expects exactly one value per model per calendar day, in date order, as the legacy Usage and Cost API's daily report provided.

The beta Usage and Cost Analytics API can rebuild that series. The developer keeps the same `group_by[]`, asks for `time_bucket_width=1d`, pages with `limit=1000`, and adds `order_by=time&order=asc` so days arrive in sequence:

```bash
curl --globoff "https://api.anthropic.com/v1/organizations/analytics/usage?\
starting_at=2026-09-01T00:00:00Z&\
ending_at=2026-09-08T00:00:00Z&\
time_bucket_width=1d&\
group_by[]=model&\
limit=1000&\
order_by=time&order=asc" \
  -H "anthropic-version: 2026-10-21" \
  -H "anthropic-beta: analytics-usage-cost-2026-08-24" \
  -H "x-api-key: $ANTHROPIC_API_KEY"
```

The Python SDK equivalent is `client.beta.organization.analytics.usage.list(...)` with `time_bucket_width="1d"`, `group_by=["model"]`, and `limit=1000`. Next, she collects rows by `starting_at` and inserts zeros for days without a row. Recent days stay unfilled, because their data may still be on its way: refreshes can take up to 24 hours.